**I went to "Model IDs and versioning" expecting Claude retirement dates, since versioning and end-of-life seem like the same topic. Wrong page?**

For retirement dates, yes. The Claude Platform treats these as two questions, with a page for each.

- "Model IDs and versioning" (https://platform.claude.com/docs/en/about-claude/models/model-ids-and-versions) explains how model IDs, aliases and pinned snapshots work.
- "Model deprecations" (https://platform.claude.com/docs/en/about-claude/model-deprecations) lists lifecycle status and retirement commitments for every Claude model.

Take Claude Opus 4.8. How an ID like `claude-opus-4-8` works is a matter for the first page. Its status, Active (legacy), and its retirement, not sooner than May 28, 2027, are the kind of information the second page tracks.